On Monday a pharmacologist shared her Claude Science chat in Claude with a teammate. By Wednesday she has added two more dose-response plots, and the teammate says he can't see them.

Sharing a chat gives teammates a view-only copy of the conversation so far, which means his copy stops at Monday's messages. To include the newer ones, she clicks **Share** in the chat, then clicks **Update**.

The teammate also asks what happens if he picks up the analysis from there. Teammates who continue the shared chat keep a copy of its messages and files, so he would have his own copy of her messages and plots.